`us`, `eu` and `global` are the regions for platforms offering Enterprise Frontier Safeguards (EFS, beta) to their customers on Claude models on Google Cloud (Google managed). A region means a group of endpoints, and every region in use needs a bucket of its own in a set location.

| Region | Endpoints | Bucket location |
| --- | --- | --- |
| `us` | US multi-region | `us-west3` |
| `eu` | EU multi-region | `europe-west4` |
| `global` | Global | `us-east4` |

Ask your Anthropic account team before using a regional endpoint. Batch prediction isn't covered by EFS.